Priya administers developer laptops at a game studio. She wants the studio's organization settings from Anthropic's Enterprise Admin Console to take effect once someone signs in to Claude Code. Several of her engineers also run Claude Code with API keys and tokens, and she does not want to shut them out.

Claude Code 2.1.336 added a managed setting for this case, `allowedAdminConsoleOrgUUIDs`. It applies an Enterprise Admin Console organization's settings after sign-in. The difference from the other setting she might consider, `forceLoginOrgUUID`, matters to her: unlike `forceLoginOrgUUID`, `allowedAdminConsoleOrgUUIDs` still allows API keys and tokens. Priya chooses `allowedAdminConsoleOrgUUIDs` in her managed settings, so engineers who sign in receive the console organization's settings and engineers who rely on keys or tokens can keep using them.